A coordinator/store layer is the first recommendation in the iOS design guidance of the video-sdk skill in the Zoom plugin, a partner-built Claude plugin in anthropics/knowledge-work-plugins. Its job is to isolate logic that is specific to the Zoom Video SDK. The guidance reads: "Use a coordinator/store layer to isolate SDK-specific logic." In the plugin's architecture this layer is labelled "Session Store / Coordinator" and sits between the SwiftUI or UIKit interface and the SDK.